**Q: I waited until after a compaction to update my `tools` array and the Claude API returned a 400. I thought that was the safe moment to change things?**

A natural break like the first request after a compaction is the cheap moment for cache-invalidating changes, but cheap doesn't guarantee accepted. Some Claude models run a prefix check, and on those models a request that edits the system prompt or `tools` can get a 400 error even at such a break.

The fix is to leave those top-level fields alone and deliver the change in `messages`, where your platform supports it. New instructions can go in a mid-conversation system message on models that support it. Tools can be added, removed, or turned off in a message; that capability is in beta.